**Glossary: request settings that Claude Sonnet 5.6 can refuse**

Four terms come up whenever code written for an earlier Claude model is pointed at Claude Sonnet 5.6, whose Claude API model ID is `claude-sonnet-5-6`.

**Forced tool use.** A request setting that obliges the model to call a tool rather than leaving that decision to it. On Claude Sonnet 5.6, a request that forces tool use can be answered with a 400 error. The model itself is built for agentic tool use; the risk lies in the forcing.

**Prefill.** Text that the caller writes as the opening of Claude's own reply, so that the model continues from it. A request to Claude Sonnet 5.6 that contains prefill can fail with a 400 error.

**Sampling parameters.** Request fields that adjust how the model picks its output tokens. When they are included in a call to Claude Sonnet 5.6, the outcome can be a 400 error in place of a response.

**Request requirements.** The heading in the Claude Sonnet 5.6 migration guide that covers settings able to produce a 400 error. It lives at https://platform.claude.com/docs/en/models/sonnet-5-6/migration-guide#request-requirements. The three settings defined above are offered as examples of what that heading covers, so code that avoids all three should still be compared against the full text there.

The wording "can return" matters in each entry. It marks a setting as a possible cause of rejection, and the migration guide is the place to learn how the rule applies to a given request. A developer who wants a list of likely breakages, with no files changed, can give Claude this prompt:

```text
/claude-api list what breaks moving to claude-sonnet-5-6. Don’t edit code.
```